An internal policy at a furniture retailer forbids beta features in production, yet its assembly-help bot on the Claude API sometimes needs a nudge to ask which model number the customer owns.

The self-clearing reminder, a system message with `clear_at: "next_user_message"`, requires the beta header `mid-conversation-system-clear-at-2026-08-21`. Without that header, the team sends a plain system message after the newest user message:

```json
{ "role": "system", "content": "Ask for the model number before giving steps." }
```

A plain message never clears, so reminders pile up as the chat grows. They also have to stay where they are. On models with preserved thinking, deleting or rewording one makes Claude's thinking after it invalid. Sending one only when something has changed keeps the pile small.

If the bot runs on a model that takes no system messages, the reminder goes in a text block in the user message.